The only lawyer at a mid-stage software company worries that a review tool will treat his business like every other one. Anthropic's product-legal plugin, from the claude-for-legal repository, addresses this in the "Who we are" section of the practice profile that its cold-start interview writes. The section records the product, whether it is consumer or B2B, who regulates it, international regions, consent decrees or active matters, and company stage. It also covers investor-driven risk overlays (board reporting, D&O constraints, public-company disclosure gating) and the jurisdiction footprint.

Risk appetite is noted as conservative, middle or aggressive, with category-specific deviations such as "aggressive on pricing experiments, conservative on children-touching features." Two fields hold his own answers: "What keeps us up at night," in his words, and the question the general counsel (GC) always asks. The skill's reasoning is that a launch blocker at a fintech can be an FYI at an ad-tech company.